**A 404 on a continue request means starting over with everything**

Sending only the newest messages works as long as the Claude Messages API can pick up the conversation that it stored. When it can't, for instance after the 5-minute expiry, the continue request fails with a 404. The client then resends the whole conversation from its own records, with `"thread": {"type": "create"}`, which begins a new thread. In the message threads beta (header `message-threads-2026-08-12`), this failure is labelled `thread_not_found` in `error.details.error_code`, and no other thread error code shares its 404 status.